`window.crossOriginIsolated` is the value checked in the debug checklist of the SharedArrayBuffer and Gallery View reference, which ships with the partner-built Zoom plugin for Claude. The checklist says to look at it in the browser's DevTools console:

```js
window.crossOriginIsolated
```

For Zoom Meeting SDK Web features that depend on SharedArrayBuffer, abbreviated SAB in the checklist, the value should be `true`.